Developers who want streamed output from Claude in Java while the SDK keeps executing their tools can have both. The tool runner in the Claude Java SDK is able to deliver a separate `StreamResponse` for every turn and still run the tools. The method that gives this behavior is `streaming()`, called on the runner as `toolRunner.streaming()`.

```java
var turns = toolRunner.streaming(); // tools are still run
```